**How the third-party configuration gets onto a device**

To switch Claude Desktop into third-party inference mode, a managed configuration has to arrive on each device. The app can download it from an Anthropic-hosted console when the user signs in with a work account, it can be pushed in full as a profile, or it can be returned at sign-in by a server the organization runs. For Claude Desktop on third-party (3P), these three routes are named the Enterprise Admin Console, the MDM profile and the bootstrap server.